**I've shipped a few products on Claude, and I assume Tsukumo Labs blames the model or the agent harness when things stall. Is that their argument?**

No, their argument points elsewhere. The description of Tsukumo Labs' Code with Claude session, "The last mile is the spec", says that for most Claude-powered products "the bottleneck isn't the model or the harness, it's the missing observation layer upstream of every prompt." The harness is the software that runs around the model, and "upstream" places the gap before any prompt is written. The claim belongs to that session description and covers most such products, not all. It connects to the company's own work, which begins with observed activity: opt-in desktop traces become reviewed specs that run as Claude-powered agents.